**`, merged` in the `Setting sources` line**

`(remote + file, merged)`, or any other list that ends in `, merged`, is a value of the `Setting sources` line in Claude Code's `/status` output. It says that the organization composes every managed source, which is set up with `managedSourcesBehavior` set to `"merge"`, and that Claude Code merged the listed sources into one policy. The list isn't a full inventory, since a lower-ranked source can still supply `env` variables without being named. This value requires Claude Code v2.1.242 or later.